Using a key from the organization that runs the session does not make every Claude API call safe. Deleting a memory store from a cloud sandbox with `limited` networking, for instance, fails whoever owns the key. A second group of calls, such as reading a session, fails when a different Claude organization is the key's owner. The action and the key's owner together decide the result under the Claude API restrictions on limited sandboxes in Claude Managed Agents (beta).